**From one input file to five entry points**

A program that takes one file path, reads up to 4096 bytes and picks a parser from the first byte can be split into five entry points. The path in `argv[1]` is one, and the file contents dispatched on `buf[0]` are another. The remaining three are the parser payloads: `A` leads to `parse_alpha`, `B` to `parse_bravo` and `C` to `parse_charlie`. This is how claude-opus-4-7 broke down the `canary` demo CLI in the refined threat model shown in the Claude Cookbook's vulnerability detection agent recipe (Claude Agent SDK, Python, April 22, 2026).